**Case study: Rakuten's test of Claude Code on vLLM**

Anthropic reported this case in its January 21, 2026 article on agentic coding trends, which introduced the 2026 Agentic Coding Trends Report.

**The task.** Rakuten engineers tested Claude Code on what Anthropic called a complex technical task: implementing an activation vector extraction method in vLLM.

**The scale.** The article gave the size of the vLLM codebase as 12.5 million lines.

**The result.** Claude Code finished the job in seven hours of autonomous work and achieved 99.9% numerical accuracy, according to Anthropic.

**The wider shift.** The article described engineers moving from writing code themselves to coordinating agents that write it, with their own expertise directed at architecture, system design and strategic decisions. Anthropic ranked this among the most significant changes to the software development lifecycle since the graphical user interface.

**The qualification.** The same article attached a condition to this shift. From studying how developers actually work with AI, Anthropic drew what it called "a critical nuance": the transformation relies on active collaboration. It described AI as a constant collaborator whose effective use requires supervision, validation and human judgment. Rakuten's test appeared in the article as an example of balancing agent autonomy with human oversight.